A mobile developer is adding "connect your Zoom account" to a fitness-class app and worries that anything shipped inside the app cannot stay hidden. The `zoom-oauth` skill in the Zoom plugin for Claude (anthropics/knowledge-work-plugins) separates two kinds of client on exactly this point.

A public client can't keep secrets. Mobile apps and SPAs (single-page apps) are the skill's examples, and its instruction for them is to use PKCE, Proof Key for Code Exchange. A confidential client can keep secrets, and backend servers are the example.

Her phone app is a public client, so she adds PKCE to the authorization code flow. In practice the authorize request carries `code_challenge` and `code_challenge_method` (`S256` or `plain`, with plain as the default), and the token exchange adds `code_verifier`. Her colleague's backend server counts as a confidential client.